When an MCP (Model Context Protocol) server changes an event's payload, it either evolves the schema additively or, for a removal or breaking change, terminates the subscription itself. SEP-3415, the Events extension (created 2026-10-05), depends on those two practices because it offers no `schemaVersion` field and no subscribe-time version negotiation. Clients that want exact drift detection might later get a `payloadSchema` hash in `_meta`, repeated on every `EventOccurrence`. That fingerprint remains a possibility, best revisited once the core protocol settles tool naming and versioning.